One server in a landscaping company's office runs the containers that let Claude read job estimates. The part-time admin has a new release verified, has already rebuilt the client container with the office proxy's CA, and is about to overwrite both image lines in the environment file.

For a Docker Compose install of an MCP tunnel in Claude Enterprise, the two settings are `PROXY_IMAGE` and `TUNNEL_CLIENT_IMAGE` in `.env`, in the install's deployment directory. Each is handled by its own case. An image already rebuilt on the new release and pinned stays as it is. Any other image gets the new digest.

So the admin keeps every image she rebuilt and pinned, and updates only what remains. Both values must be digests that she verified or built, because the daily renewal also runs the image in `PROXY_IMAGE`.